Claude Team and Enterprise plans include single sign-on (SSO) via SAML, SCIM for user provisioning, role-based access controls, and admin-managed plugin and skill marketplaces. Claude Science, Anthropic's local application for scientific analysis, is governed from the same admin console. A Team admin enables it under capabilities settings. An Enterprise admin scopes it to specific groups via a role with the Claude Science permission before enabling the capability.